A contractor trying to pull Georgia's provider manuals finds that the documents have no ordinary links. They appear only after he picks an item from a dropdown and clicks, and the identifier he noted earlier no longer works.

REFERENCE-DATA.md, in the fraud-detection skill of Anthropic's `anthropics/healthcare` repository, classes this site as an ASP.NET/DNN postback portal. On such a portal, document IDs sit behind `__doPostBack` calls or dropdowns. GA, NJ, CT, WI, KS, DE and DC serve their Medicaid policy this way.

Because the IDs are reached only through the form, `curl` is the wrong tool. The document says to use a browser through `claude-in-chrome`, setting the field with `form_input` and then clicking. It also notes that doc IDs on these portals rotate, which explains why his saved identifier stopped working and why he has to retrieve the current one through the browser.